`code_execution_20250522` is a code execution tool version to leave behind when Messages API code goes from Claude Haiku 3.5 or earlier to Claude Haiku 5.5. The target is `code_execution_20250825` or a later version. Code that uses the text editor tool moves it to `text_editor_20250728`. Both updates come on top of the changes that apply to every starting model.

```text
code_execution_20250522  ->  code_execution_20250825 or later
text editor tool         ->  text_editor_20250728
```